Posting a journal, filing a return, or creating, editing or deleting a record are all outside what an accounting firm can do through Dext's integration with Claude. Its listing on the Claude marketplace says "Every tool is read-only." What the Dext connector does is read data, both from Dext itself and from the accounting software that the firm has connected.